**The `autoContinueAtUsageLimit` managed setting in Claude Code**

`autoContinueAtUsageLimit` is set in managed settings and lets administrators control, for their whole fleet, whether Claude Code starts waiting on its own after a session or weekly usage limit on a subscription plan. The wait is available on Claude Code v2.1.234 or later, and it continues the interrupted task automatically once the usage window resets. In some cases Claude Code begins the wait by itself, and in others the developer picks it from `/rate-limit-options`.